Before trusting an AI model's answer on a topic, it is tempting to wonder simply whether the model knows it. That framing is less practical than thinking about the training data, because a model's coverage is uneven: it is well-stocked on some subjects and thin on others. For this reason the Knowledge lesson in Claude Academy's AI Capabilities and Limitations course swaps "does the AI know this?" for a question of degree, "how well-represented was this in what it read?"